**Q: Why does the `agent` object look different from one workflow thread to the next within a single run?**

It reflects where the agent came from. Claude Managed Agents (beta) has two cases for the threads of a dynamic workflow run.

An agent listed in `workflows.predefined_agents` appears as that agent's snapshot. A roster agent's delegated thread looks the same, and `workflow_run_id` is the only field that distinguishes the two.

An inline agent is one the workflow defines itself. Its `agent` has `type: "inline"` along with the `name`, `description` and `system` that the workflow assigned, and the remaining fields show what that agent runs with. Three fields are absent: `id`, `version` and `multiagent`. Parsers should test for `type: "inline"` before reading any of those three.